Budget season has arrived, and a finance director is asked whether handing work to AI ever shows up in profit or only in anecdotes about saved time. She looks for a company that has put a number on it.

Anthropic's customer story on Canto, a digital asset management software company, reports one. Canto runs agents on Claude across GTM (go-to-market) motions, support tickets, code review, QA (quality assurance), and manual finance work, adding 5 points of cash EBITDA in 2026. EBITDA stands for earnings before interest, taxes, depreciation, and amortization. CEO Wain Kellum describes the figure as a midpoint: "We are midstream in our effort and have already added 5 points of cash EBITDA." He said Canto expects to add meaningfully more the following year while continuing to grow the top line.